**Disconnected mechanisms and mis-aggregated headlines**

A disconnected mechanism and a mis-aggregated headline are two defects that make an eval unfit for hill-climbing a Claude-powered app. In the first, the thing being tuned is not wired into what the eval exercises. In the second, the summary number is computed wrongly from the individual cases. With either defect, the loop improves an artifact and ships nothing. Two proofs are due before the first round: that the mechanism is wired, and that the headline recomputes from raw per-case results.